**Briefing: how prototyping shaped the Claude Managed Agents API**

*Basis.* This briefing summarizes claims by Jess Yan, the Claude Managed Agents product manager, in her claude.com article "Product development in the agentic era," where she explains how the product unblocks her and frees time for honing her craft.

*The problem with documents.* API design, Yan says, used to live in documents and comment threads. She argues that a spec which reads elegantly in a document can fall apart the first time someone tries to build against it.

*The new method.* With Claude Code she can sketch an agent against pre-production versions of the Managed Agents API specs and have a real prototype running end-to-end within an afternoon.

*What changed as a result.* The team reshaped API abstractions and Claude Console UX several times based on what it learned building with its own primitives. In Yan's view, even a multi-week doc review would never have surfaced these changes, and they would otherwise have come up too late, through user feedback.

*What stayed.* The team still debates API shapes, and it still runs raw curl requests to make sure it is happy with the bare-metal experience.

*The payoff.* Yan describes it as two-pronged and calls it "the biggest unlock." Building easily against her own product raises the ceiling on what she can imagine shipping next. Once the product is live, the same development skill lets her automate the long tail of operational work that used to stall in her backlog.